No job goes up on LinkedIn from Claude until the user selects "Agree and post." That choice comes after an interactive review, which LinkedIn opens when Claude has finished drafting the job description. In the review, the user sees the complete job and the Jobs Terms that apply to it. This sequence of draft, review, and explicit agreement is how the LinkedIn Hiring Pro plugin handles its one free job posting.